**Design Note: What Reference Answers and a Claude Judge Provide, and What They Cost**

*Context.* The Claude Cookbook guide "Retrieval augmented generation" (July 2, 2024) grades its Python retrieval augmented generation (RAG) pipeline by pairing each question with a reference answer and asking a Claude model whether the generated answer agrees with it. The recorded run used Claude 3 Haiku as generator and Claude 3.5 Sonnet as judge.

*What the references contain.* Each one states product facts that a good answer must carry. As written for that 2024 evaluation set, one named Voyage AI as the embeddings provider that Anthropic recommends, with models customized or fine-tuned for particular domains and individual customers. Another gave two benefits of Claude for Sheets: parallel testing of prompts across evaluation suites, which beats running chained prompts one after another for speed, and a good fit for office work like survey analysis and data processing.

*How agreement was decided.* Claude 3.5 Sonnet compared meaning, not text. It passed the Voyage AI answer even though that answer described the model offerings more fully than the reference did. It passed the Claude for Sheets answer, which worded the two benefits differently and left out the explicit speed comparison, because the core point survived. It failed an answer that supplied general best practices where the reference listed specific critical steps.

*Cost.* Generation plus judging took roughly 5 seconds for each question, and the estimate for all 100 questions was 8 minutes or so. Retrieval evaluation, which only compares retrieved chunk links with the correct ones, finished the same 100 questions in about 6 seconds.

*Consequence.* Full evaluations can take a while and may run into rate limits depending on usage tier. The complete end-to-end pass can be skipped to conserve tokens.